Before a quarterly retrospective, a tech lead at a furniture retailer wants to know whether code quality in the storefront project has been moving up or down. She also suspects that the rules her team reviews against may need revising.

Both questions belong to the `insights` component of Verity by Codacy, a plugin in the Claude marketplace described as a pair programmer for coding agents. The component reports project quality metrics from accumulated run data, so its numbers come from runs that Verity has already made. It also manages the Standard's evolution suggestions. The Standard is chosen during Verity's setup, either the team's own or project rules written from a repo profile. According to the listing, `insights` is meant for when the user asks for quality trends or metrics, or asks whether the Standard should change.